**What does /pdf-viewer:fill-form actually do, and where does it come from?**

`/pdf-viewer:fill-form` is one of the commands in the PDF Viewer plugin, which lives in Anthropic's GitHub repository anthropics/knowledge-work-plugins. It has Claude help you complete a fillable PDF form inside a live, interactive viewer, so you get direct visual feedback on each field as it is filled and can undo or edit values there. The command's description reads "Fill PDF form fields interactively with live visual feedback". Its argument hint is `[path-or-url]`, meaning you can optionally pass a local file path or a URL pointing to the PDF. The same plugin also provides `/pdf-viewer:open`, `/pdf-viewer:annotate` and `/pdf-viewer:sign`.